**Two questions about `ant` with Claude Platform on AWS. Can I use a key from the AWS Console rather than signed requests? And since `AWS_REGION` is always set in my shell, am I already hitting AWS?**

On the first, yes. With `ant` 1.42.0 or later, an API key generated in the AWS Console can replace SigV4 request signing. Put it in `ANTHROPIC_AWS_API_KEY`, or pipe it on standard input to `--aws-api-key-stdin`:

```sh
export ANTHROPIC_AWS_API_KEY="your-aws-console-key"
```

On the second, no. `AWS_REGION` by itself never makes `ant` choose Claude Platform on AWS. Any of three things does select it: the workspace ID (`ANTHROPIC_AWS_WORKSPACE_ID` or `--aws-workspace-id`), the `--aws-region` flag, or an AWS API key. The region flag counts as a selector even though the region environment variable doesn't.